The incident-response skill in Anthropic's Engineering plugin does more when connectors to outside tools are available, which it refers to by placeholder names. If `~~monitoring` is connected, it pulls alert details and metrics and shows graphs of the affected metrics. With `~~incident management` connected, it creates or updates the incident in PagerDuty/Opsgenie and pages on-call responders. A `~~chat` connection lets it post status updates to the incident channel and create a war room channel.